In a board-game rules assistant, Claude sometimes asks another model for a second opinion on tricky rulings. The opinion that matters fits in a few lines, yet the developer keeps waiting on, and paying for, long essays that nobody reads.

The second opinion comes from the advisor tool, through which Claude calls an advisor model. On June 2, 2026, the tool gained a `max_tokens` parameter that caps the advisor model's output for each call. It was meant for workloads that don't need full-length advisor responses, and it reduces both latency and output token cost.

The setting belongs on the advisor tool's own definition inside the request's `tools` array, at this path:

```
tools[].max_tokens
```

Because the cap is per call, every consultation that the rules assistant makes during a game is limited separately to the number that the developer picks.